**The `hooks` option and `HookMatcher`**

`hooks` is the `ClaudeAgentOptions` option that registers hooks in the Claude Agent SDK for Python. Hooks are Python functions that the Claude Code application invokes during the agent loop. The value is a dict mapping an event name, such as `"PreToolUse"`, to a list of `HookMatcher` objects, a class imported from `claude_agent_sdk`. The options then go to `ClaudeSDKClient`. Below, `check_bash_command` is your async hook function.

```python
from claude_agent_sdk import ClaudeAgentOptions, ClaudeSDKClient, HookMatcher

options = ClaudeAgentOptions(
    hooks={
        "PreToolUse": [
            HookMatcher(matcher="Bash", hooks=[check_bash_command]),
        ],
    }
)

async with ClaudeSDKClient(options=options) as client:
    await client.query("Run the bash command: ./foo.sh --help")
```